**Will our EDR sensor stop malicious activity inside the Cowork virtual machine? And how does it get installed?**

It won't stop anything. Endpoint Detection and Response (EDR) sensors in the Cowork virtual machine run in detection mode, so they report activity to your security team without blocking it. Admins set up the integration through device management on macOS and Windows. Every time the virtual machine starts, Claude verifies the sensor package's signature from your EDR vendor and only then installs it. The integration works with supported EDR vendors, which the Help Center lists. Anthropic described it as a beta on November 5, 2026.